**Best practices for large webinars in the Zoom plugin's Meeting SDK webinars reference**

The Meeting SDK webinars reference in the partner-built Zoom plugin (anthropics/knowledge-work-plugins) lists four best practices for large webinars. First, disable attendee video, which is already the default for webinars. Second, use Q&A instead of chat, since Q&A is more organized for large audiences. Third, pre-register attendees for better tracking and control. Fourth, test with a practice session, which hosts can run before a webinar starts, to verify the setup before going live.